**Q: I thought Claude smart reports were purely about spend. Do they help a team actually work better?**

Cost is only part of it. Smart reports on Claude Enterprise also point to improvements in three ways.

When the same friction shows up across many sessions, the report names it, and the fix is often a connector or setting an admin can turn on in minutes. The report also identifies patterns a team keeps reinventing and gives you a starting prompt to package them as a shared skill. Finally, it surfaces sessions worth copying, such as one that produced a complete pipeline digest or a batch of account briefs, so you can point the rest of the team to them and they can follow the same pattern.